# Text Versus Shapes: Two Coloring Rules in brand-guidelines

Anthropic's brand-guidelines skill, published in the GitHub repository anthropics/skills, gives artifacts the company's look-and-feel. It colors text by one rule and non-text shapes by another.

| | Text | Non-text shapes |
|---|---|---|
| How the color is chosen | Selected based on the background | Cycled through the accent colors |
| What is kept | Text hierarchy and formatting | Visual interest, while staying on-brand |

For text, the skill describes its method as "Smart color selection based on background". What sits behind the words decides their color, and the existing hierarchy and formatting of the text survive the styling.

For shapes that are not text, the skill draws on Anthropic's three accents and rotates through orange, blue and green. Each accent has an exact value and a rank in the skill's palette. The primary accent is Orange at `#d97757`, the secondary accent is Blue at `#6a9bcc`, and the tertiary accent is Green at `#788c5d`. The cycle lists the colors in the same order as their ranking.

The skill describes one mechanism for putting color onto an artifact. Colors are expressed as RGB (red, green, blue) values and applied through python-pptx's `RGBColor` class. According to the skill, RGB values allow precise brand matching, and the approach maintains color fidelity across different systems.